**If I leave `allowedChannelPlugins` as `[]` in Claude Code managed settings, it falls back to Anthropic's default list, right?**

No. Claude Code uses the default Anthropic allowlist only when the key is unset. An empty array is a list with nothing on it, so it blocks every channel plugin, meaning the plugins that push messages into sessions:

```json
{
  "allowedChannelPlugins": []
}
```

There is one exception: a channel plugin isn't blocked when a user loads it with the `--dangerously-load-development-channels` flag. If you want the default Anthropic allowlist, remove the key from your managed settings. In either case, Team and Enterprise plans and Anthropic Console accounts with managed settings need `channelsEnabled: true` before the allowlist takes effect.